Sofia operates the gateway for a retail company and has been asked to make request logs show which team a cost belongs to. She wants to know what to change on the server first.

On a Claude apps gateway, logging spend by group starts with the `billing_group_tag` key. She sets it to a short label in the `admin:` block of `gateway.yaml` and redeploys:

```yaml
admin:
  billing_group_tag: team
```

The label stays between Claude Code and the gateway. Each gateway replica, and each developer's machine, needs Claude Code v2.1.327 or later.

Sofia should check for one side effect. If `gateway.yaml` had no `admin:` block before, this edit also turns on spend tracking at the redeploy, and developers then see their spend in `/usage`. The remaining steps are for developers to sign in again and for `attributionProject` to name their group.